**Q: True or false: `agent_with_overrides` in Claude Managed Agents reconfigures the whole team for that session?**

False. In a multiagent session (beta), the coordinator is the agent that delegates, and its roster lists the agents it can delegate to. Overrides passed through `agent_with_overrides` reach the coordinator and any copies it spawns from a `{"type": "self"}` roster entry. They stop there.

Take a roster holding a `summarizer` agent's ID plus `{"type": "self"}`. The coordinator and its self copies run with the overridden configuration. The `summarizer` runs as it was created, because overrides never propagate to roster agents referenced by ID. When planning an experiment on such a session, count on the ID-referenced workers behaving according to their own stored configuration.